A logistics company drives a carrier's tracking website through an older job queue. Each job performs one browser step and reports back, so the system has no way to handle a reply from Claude that asks for three steps together.

With the browser use tool on the Claude API (`browser_toolset_20260801`), Claude can return several member tool calls, such as `left_click`, `type`, and `key`, in one turn. An executor that can run only one call per round trip can turn this off. In the Messages API request, the developer sets `disable_parallel_tool_use` to `true` inside `tool_choice`. Claude then returns at most one member call for each turn, which fits the queue's one-step jobs.

The price is more round trips. A click, a typed query, and an Enter key that could have shared one turn now take separate turns, each answered with its own `tool_result`.